**`~/.claude/themes/` in Claude Code**

The `~/.claude/themes/` directory holds custom color themes for Claude Code, one per `.json` file. A theme file has two parts: `base`, which names a built-in preset, and `overrides`, a map of color tokens applied on top of that preset. You can run `/theme` in a session to create a theme, or you can write the JSON by hand. After you select a custom theme, Claude Code records `custom:<slug>` as your theme preference.